Columns that never line up, formatting that cannot be applied consistently and an unprofessional look are the problems that follow when rows of figures on a slide are separated with `|` characters, tabs or spaces rather than placed in a real PowerPoint table object. Anthropic's financial-services repository on GitHub treats this as a critical anti-pattern, calling it text-based "tables." The warning appears in the pitch-deck skill of the Pitch Agent plugin, which guides Claude through populating investment banking pitch deck templates and states plainly that separator-based text is not a table.